**Replies got slower after we merged five teams' rules into one complex system prompt. Claude Opus 4.8 has adaptive thinking on and seems to use it constantly. What can we add?**

With `thinking: {type: "adaptive"}` set, Claude Opus 4.8 can think more often than you'd like, and large or complex system prompts are one situation where this occurs. The triggering behavior responds to prompting, so add steering text such as:

```text
Thinking adds latency and should only be used when it will meaningfully improve answer quality — typically for problems that require multistep reasoning. When in doubt, respond directly.
```

After adding it, measure the effect on performance, as you would with any prompting change, so that you know how answer quality held up.